The `/pre-meeting` skill in Claude for Financial Advisors distinguishes a rejection of one account from a rejection of the whole household. If the portfolio analytics platform refuses a single account, Claude is told to offer to leave that account out, with the total visibly adjusted, and analyze the rest. This is the same choice offered for a position that the security search couldn't resolve. The decision is the advisor's, and the account itself is never reshaped.